**SEP-2322 and the rejected bidirectional stream**

SEP-2322, Multi Round-Trip Requests, is a Model Context Protocol (MCP) proposal created on 2026-02-03 that reached Final status. Its authors considered replacing the HTTP transport's SSE streams with a bidirectional stream and turned the idea down. The wire protocol would have become more complicated, for example by requiring HTTP/2 or HTTP/3. Environments unable to hold long-lived connections would still have had trouble, and fault tolerance issues would have remained unaddressed. The proposal is kept as a historical record, and the current MCP specification is authoritative.